**Q: Our onboarding script sends invites and pulls usage reports. Can the Anthropic Terraform provider's organization resources take over those jobs?**

No, keep those calls in your script. The organization resources in the Anthropic Terraform provider call the Admin API, but they cover only part of it: workspaces and their members, service accounts, federation rules, encryption keys, and OpenTelemetry destinations. For the rest of the Admin API, such as invites, usage reports, and Developer API keys, call the Admin API directly. A workable split is to let Terraform define the workspace and its membership with `anthropic_workspace` and `anthropic_workspace_member`, while your script keeps handling invites and reports.